While reading a review of her file server, a maintainer is surprised that a setting meant for troubleshooting was marked as affecting security. The Claude Security plugin's configuration interaction audit explains why: it classifies options by where the code reads them, never by name.

An option counts as security-relevant if its internal variable can influence an enforcement point, the code location where a security check executes. There are three ways to do so: the variable appears in a guard on the enforcement path, it gates initialization the enforcement depends on, or it feeds data the enforcement consumes. The audit notes that options named debug, compat, legacy, performance, or test frequently classify as security-relevant by this test. Claude records the rationale for each option, along with the exclusions, so the maintainer can see why her troubleshooting setting was included and why others were left out.